The `/claude-api preserved-thinking-migration` subcommand, part of the `claude-api` skill in Claude Code, runs in five steps: Scope, Find, Measure, Fix, and Report. Its job is to repair code that invalidates Claude API `thinking` blocks by editing the `system` prompt, `tools`, or messages before them. Report comes last and summarizes three things: each cause, the change made for it, and the counts before and after.